**Reporting a failed tool call in MCP sampling**

When a tool use ends in an error during Model Context Protocol (MCP) sampling, the result block can flag it with a boolean set to true, and the description of what went wrong usually goes in `content`. Omitting the flag means false, so an unflagged result is not marked as an error. The flag is the `isError` field of `ToolResultContent`. Protocol version 2026-07-28 deprecated that interface under SEP-2577, and it stays specified for twelve months or longer.